**Worked example: Okta sign-in for Vertex AI in Claude Desktop on 3P**

A company signs its staff in through Okta and wants Claude Desktop on 3P to reach Vertex AI with those accounts instead of Google identities. The three Workforce Identity keys used here have existed since 1.10628.0.

The administrator begins with `inferenceVertexWorkforceAudience`, entering the workforce-pool provider audience. Setting this string switches sign-in to the company's identity provider (IdP) followed by a GCP STS exchange.

Next comes the `inferenceVertexWorkforceOidc` object, which tells the app where users sign in before their ID token is exchanged at GCP STS. Its attributes, with placeholder values:

```json
{
  "clientId": "YOUR_DESKTOP_APP_CLIENT_ID",
  "issuer": "https://idp.example.com",
  "redirectPort": 8123
}
```

`clientId`, the one required attribute, identifies the desktop app registration at the IdP, a public client with PKCE. For `issuer`, the administrator takes the provider's HTTPS discovery URL and removes `/.well-known/openid-configuration`. A trailing slash is added if the `issuer` value in the discovery document ends with one. The alternative is to omit `issuer` and give both `authorizationUrl` and `tokenUrl` as HTTPS endpoints.

Okta requires an exact port match, so the integer `redirectPort` fixes the loopback port for the sign-in redirect; left unset, the app would use a free port each time. The administrator picked 8123 and registers `http://127.0.0.1:8123/callback` in Okta. Had `redirectHost` been `localhost`, the URI would be `http://localhost:8123/callback`.

Finally, `inferenceVertexWorkforceUserProject` ("Workforce Identity billing project") stays empty, so STS billing and quota go to the project in `inferenceVertexProjectId`. All three keys are consent required: values from a bootstrap server wait for user approval by default, while an MDM profile applies them with none.